# What happens to requests and files when the mcpdo daemon shuts down normally

Requests already in flight get a brief grace period when the mcpdo daemon in MCP Inspector v2 shuts down in an orderly way, but anything new is turned away. All open MCP connections are closed. Afterwards the daemon directory no longer contains the socket, the token file or the lock, because the `mcpdod` process deletes them. This behavior is the daemon's clean stop, as opposed to a crash.